# Handover note for the next owner of an MCP tunnel

You are inheriting an MCP tunnel on Claude Platform. Four things are worth knowing before the first change.

**Status.** The feature is in research preview, available by requesting access. Instructions written for tunnels in Claude Enterprise describe a different arrangement: those tunnels have their own credentials and do not use the Claude Platform token and headers.

**Where management happens.** The Tunnels REST API at `/v1/tunnels` covers these operations:

- creating, listing and archiving tunnels
- registering CA certificates
- revealing or rotating the tunnel token

**Old automation.** Search the scripts for `/v1/organizations/tunnels`, `mcp-tunnels-2026-05-19` and `org:manage_tunnels`. Those strings mark the previous Admin API surface, which is deprecated. It keeps working during a migration window, so a passing job does not show that a script is current. The replacements are the path `/v1/tunnels`, the beta header value `mcp-tunnels-2026-06-22`, and the scope `workspace:manage_tunnels` on the Workload Identity Federation (WIF) token.

**Certificates.** Find out how they were issued. If the tunnel's setup component generated them, they already comply with the requirements, and they have two lifetimes. The ECDSA P-256 CA lasts 5 years. The RSA 4096-bit server certificate, which has a wildcard Subject Alternative Name, lasts 90 days. The detailed certificate requirements become your concern only when certificates come from your own PKI.

A CA certificate is uploaded with `POST /v1/tunnels/{tunnel_id}/certificates`. Up to two can be active on one tunnel simultaneously, and that overlap lets a CA be rotated without downtime.